**updateVirtualBackgroundImage and related methods (Zoom Video SDK for Web)**

`updateVirtualBackgroundImage(image)` sets the virtual background on `Stream`, the media object of the Zoom Video SDK for Web. The options are `'blur'`, a custom image URL, or `undefined`, which removes the virtual background. `previewVirtualBackground(canvas, image)` shows a preview and `stopPreviewVirtualBackground()` ends it. `getVirtualbackgroundStatus()` returns a `VirtualBackgroundStatus`; the method name has a lowercase "b" in "background".

```typescript
stream.updateVirtualBackgroundImage('blur');
stream.updateVirtualBackgroundImage('https://example.com/image.jpg');
stream.updateVirtualBackgroundImage(undefined);
const status = stream.getVirtualbackgroundStatus();
```